**Authenticating a Zoom Windows app behind a corporate proxy**

When a Zoom Meeting SDK app on Windows has to work behind a corporate proxy, or needs SSL certificate handling, it takes one extra step between calling `InitSDK` and starting authentication. That step is registering a network connection handler. The advice comes from the authentication guide in the partner-built Zoom plugin, published in Anthropic's knowledge-work-plugins repository on GitHub, which marks the step as optional and says the majority of apps have no need for it.